**The inventory vendor already did half the work**

A plant nursery's website assistant, built on Claude's Messages API, needs to check which saplings are in stock. The inventory vendor runs a server that speaks Model Context Protocol (MCP), the open protocol that standardizes how applications provide context to language models. The nursery's lone developer has started writing the piece that would sit between that server and Claude.

That middle piece is an MCP client, and the Claude API can make it unnecessary. The MCP connector lets API users connect to MCP servers directly from the Messages API without building a client. It integrates MCP-compatible tools and services and supports features such as tool calling, which suits a stock lookup.

The MCP connector is available in beta, a status that the developer should weigh when planning the launch.